# Questions and Answers on Skill Quality in plugin-dev

**What does plugin-dev offer for checking a skill?**
Plugin-dev is Anthropic's toolkit for developing Claude Code plugins. Its skill-development skill contains a validation checklist meant to be run before a skill is finalized. A skill is a `SKILL.md` file, with frontmatter and instructions, plus optional resources.

**How is the checklist organized?**
It has five groups. They are structure, description quality, content quality, progressive disclosure (keeping detail in separate files that load as needed) and testing.

**What makes a description pass?**
Four conditions apply to the frontmatter `description`. It uses third person, as in "This skill should be used when...". It includes the specific trigger phrases that users would say. It lists concrete scenarios such as "create X" or "configure Y". It is not vague or generic.

**What has to be true after testing?**
The skill should trigger on expected user queries, and its content should be helpful for the tasks it is intended for. References should load when needed. The testing group also includes a check on the files themselves: no information may be duplicated across them.

**Which errors does the skill single out as common?**
It lists four: a weak trigger description, too much content in `SKILL.md`, second-person writing, and missing references to bundled resources.

**Do the mistakes line up with the checklist?**
Each has a matching item. The weak description falls under description quality. Excess length and second person fall under content quality, which asks for a lean body in imperative/infinitive form. Unmentioned resources fall under progressive disclosure, which requires `SKILL.md` to reference them.